**Q: Can't find any workspace geo option on Claude Platform on AWS. Does that mean data residency isn't available there yet?**

It is available, and its status on Claude Platform on AWS is stable. What you can't do on that platform is configure workspace geo, the setting that determines where data is stored at rest and where endpoint processing such as code execution occurs. Claude Managed Agents sessions there run with an effective workspace geo of `"us"`.

The other half of data residency, inference geo, is under your control. Claude Platform on AWS accepts the `inference_geo` parameter on Claude 4.6 and later models, with `"us"` for US-only inference or `"global"` for any available geography.